The microsoft-skill-creator skill is part of the Microsoft Docs plugin for Claude, which links Claude to official documentation on learn.microsoft.com. It helps users build custom hybrid knowledge packages for specific Microsoft technologies. Such a package combines two parts: local reference content and dynamic documentation lookups. The plugin's remaining skills are microsoft-docs and microsoft-code-reference.